**The Files API and its effect on PDF handling**

The Files API at `/v1/files` holds uploads until someone explicitly deletes them or their configured expiration arrives. It is eligible for neither zero data retention (Legacy ZDR or the beta Enterprise Frontier Safeguards ZDR) nor HIPAA readiness. PDF support in the Claude Messages API is rated "Yes" for both, with a limit on the HIPAA side: eligibility applies to PDFs sent inline through `/v1/messages` and excludes PDFs supplied through the Files API.